List every model that your agents can name before you move a self-hosted Claude Managed Agents server to `inference.provider: gateway`, because an unmapped model is refused. Each one needs a line that gives the gateway's ID for it as a quoted value, such as `claude-opus-5-6: "corp-claude-opus"`. If the gateway uses the `vertex-raw-predict` format, that value can't include a colon. The lines belong in `inference.gateway.model_map`.